**We run an internal Slack bot and a customer-facing app on the same Priority Tier commitment. Only the app should spend it. What do I change on the bot?**

Send the bot's Messages API requests with `service_tier="standard_only"`. That value uses only standard tier capacity, so the bot leaves your Priority Tier capacity untouched. In the Python SDK:

```python
client = anthropic.Anthropic()

message = client.messages.create(
    model="claude-sonnet-4-6",
    max_tokens=1024,
    messages=[{"role": "user", "content": "When is the next team lunch?"}],
    service_tier="standard_only",
)
```

Omitting the parameter has the opposite effect, since the default is `"auto"`, which uses Priority Tier capacity whenever it is available. Keep the app on `"auto"`. The bot's calls will get the standard tier's best-effort availability. This setup matters only to organizations with an existing commitment, as service tiers are legacy.